Copying a drafted check-in into her mail client, Mei, an associate general counsel, sees a header at the top of the file and wonders whether it belongs on the message to the firm.

It does not. The oc-status skill in the litigation-legal plugin, in Anthropic's GitHub repository anthropics/claude-for-legal, distinguishes two markings. The work-product header on each markdown draft applies only to that internal record. The outgoing email goes to outside counsel on a retained matter, which the skill describes as itself a privileged communication.

The sent email should therefore carry, at the top, the house privilege marking from the privilege conventions in `~/.claude/plugins/config/claude-for-legal/litigation-legal/CLAUDE.md`. Typically that marking reads:

```
Privileged & Confidential — Attorney-Client Communication / Attorney Work Product
```

Mei leaves the internal header out and places her house marking above the email body.